Strong performance at a reduced price is possible when Claude Opus 4.8 operates a computer through computer use. Test settings against your own workload to find the ideal ones, and try different levels of the effort parameter, which trades capability for speed and lower cost, as a further way to tune behavior. Where the workload is particularly cost-sensitive, the image sizes to try are 1366×768 and 720p.